Some tools in an MCP app exist only for its widget, geometry fetchers and image fetchers among them, and they should stay out of Claude's tool list. Keeping them out is a hard review criterion for the Claude connector directory, met by marking each one as follows:

```
_meta.ui.visibility: ["app"]
```

The rule is the "Helper tools" item in `directory-checklist.md`, part of the `build-mcp-app` skill in the `mcp-server-dev` plugin.